**Six event types in a Claude stream. Which one do I show the user?**

Show the content of the ContentBlockDelta events. In a Claude API stream, they carry the chunks of actual generated text, and they repeat as Claude produces more of the response. The other five types (MessageStart, ContentBlockStart, ContentBlockStop, MessageDelta and MessageStop) tell you when a message or a content block starts and finishes. If you work in Python and want to skip sorting events yourself, the Claude Python SDK's `client.messages.stream()` exposes `stream.text_stream`, which filters out everything except the text content.